Two backend engineers file tickets the day after their Claude Enterprise admin chooses a starting model for the company. One says Claude Code in his terminal ignores the choice. The other says several models she was allowed to use have vanished from the picker in VS Code.

The Claude Code version accounts for both tickets. CLI versions earlier than 2.1.199 don't pick up the organization default model. Versions 2.1.196 through 2.1.198 also had a bug: when an organization set a specific default, other enabled models disappeared from the model picker in the CLI and in the VS Code extension. The fix is the same for each engineer, which is to update Claude Code to 2.1.199 or later. That resolves the ignored default and the missing models.